# Troubleshooting Claude Code: Three Behaviors That Look Like Faults

## Earlier parts of a long session have been condensed

**Cause:** Claude has a context window, which limits how much it can store and reference. The conversation, file contents, command outputs and more all count toward it. On reaching the limit, Claude Code compacts the conversation: it automatically determines what can be removed or summarized so that the window returns to a usable size.

**Response:** Compaction is expected behavior. If a detail matters to the current task, add it as context again.

## Claude made a change, then started another attempt

**Cause:** Claude Code runs an agentic loop that ends each pass by verifying the results against the prompt. Results that miss the goal send Claude back around for another try, and this continues until they are complete and verifiable. Claude finishes and waits for a new prompt once the check passes.

**Response:** Let the loop continue, or interrupt if the attempts are heading the wrong way.

## An action was blocked in Auto mode

**Cause:** Auto mode is the permission mode that removes routine permission prompts, but it does not remove oversight. A classifier running in the background checks most actions and is aimed at stopping those that are destructive, irreversible, or directed outside your environment.

**Response:** Watch what Claude does next. It usually finds a safer way to proceed, or it asks you for the go-ahead, in which case the decision is yours.